**Code unchanged, linked PDFs suddenly failing**

*Messages API now returns `organization_media_urls_disabled`. Need a workaround today.*

Your request carries an image or PDF with a `url` source, and **Allow images and PDFs by URL** is switched off for your organization. An organization admin controls it on the Claude Console's **Capabilities** page; it exists on the Claude API, Claude Platform on AWS, and Claude Models on Google Cloud (Anthropic managed).

Two source types keep working while it is off: base64-encoded data, and a `file_id` returned by the Files API. In the Python SDK, an image block with a base64 source looks like this, where `image_data` holds the encoded file:

```python
{
    "type": "image",
    "source": {
        "type": "base64",
        "media_type": "image/png",
        "data": image_data,
    },
}
```